Workflow-run guidance for a Claude Managed Agents (beta) agent is a system prompt instruction with two halves: which tasks in the agent's domain deserve a run, and which small ones the agent handles alone. A workflow run is a background program that runs many agents, each of which uses tokens, so reserve runs for tasks that need them. A contract-review agent uses this text:

```text
You review contracts. When you're asked to review more than a few contracts, start a workflow run that reads them in parallel and combines the findings. Review one or two contracts yourself, without a run.
```

Dynamic workflows are unavailable on Amazon Bedrock.